Why might a fresh create request fail with a 400 when only the system prompt was reworded? In the Claude Messages API's message threads beta, which stores a conversation briefly on the server, a new `system` or `tools` value requires a new thread with the full history. That history may include earlier reasoning, which the change invalidates on Claude Haiku 5.5, Claude Sonnet 5.5, Claude Sonnet 5.6, Claude Opus 5.5, Claude Opus 5.6, Claude Mythos 5.1, Claude Mythos 5.2, Claude Fable 5.1 and Claude Fable 5.2. The blocks at fault are `thinking` and `redacted_thinking`, and all of them have to be omitted to avoid the error.